The `clearance` skill, the trademark first pass in the `ip-legal` plugin of Anthropic's anthropics/claude-for-legal repository, tells Claude to place a disclaimer at the top of every output. The disclaimer opens with "This is a first pass, not a clearance opinion." Claude is instructed not to drop it and not to soften it. The text closes by saying that a registered trademark attorney evaluates before anyone adopts, files or invests in the mark.